**Q: I imported my memories from another AI service into Claude. My projects came through, but my hobbies are missing. I'm still on legacy memory. Is this a bug?**

It may not be. On the legacy memory experience (where Memory appears in Settings > Capabilities, or the updated Settings layout shows a "Generate memory from chat history" setting), Claude's memory is designed to focus on work-related topics so that Claude is a more effective collaborator. Because of that focus, imported personal details that have nothing to do with work may not be retained. Memory imports are also experimental, so Claude may not always incorporate what you import. If a missing detail matters to you, add it to Claude's memory yourself as an edit.